# True or false: how far a self-hosted Managed Agents server matches the hosted service

A self-hosted Claude Managed Agents server offers the same API as Anthropic's hosted Managed Agents service, with some differences in features. Judge each statement before reading the answer.

**1. A session can ask a grader to check the work against a rubric.**
False. That feature, called outcomes, isn't available on a self-hosted server. Sending `user.define_outcome` returns a `400` error, so the task is described in a `user.message` event.

**2. The prebuilt skills from the hosted Skills examples can be given to an agent.**
False. They aren't available, and you upload custom skills instead. Each skill keeps its files in a single top-level folder, as in `my-skill/SKILL.md`.

**3. Two self-hosted servers might offer different web tools.**
True. The set of web tools depends on the server's inference provider, as do some fields of an agent definition. On any self-hosted server, web tools have to be turned on before agents can search or fetch.

**4. Dynamic workflows are always fully available in multiagent orchestration.**
False. When agents hand work to other agents, the server's settings can limit dynamic workflows or switch them off.

**5. Every deployment has to run workers of its own.**
False. Both the quickstart stack and the Kubernetes Helm charts create an environment and run its workers, which execute the agent's built-in tools. Your own workers are needed only when those aren't enough.

**6. A webhook from the server can trigger a worker.**
False. A self-hosted server sends no webhooks. The other ways of running workers for self-hosted sandboxes carry over, with the same `ant beta:worker` commands and SDK workers.